An e-learning platform grades short essays with Claude and also runs a bulk warm-up script that fires throwaway requests. The developer wants detailed monitoring records for grading and none for the warm-up traffic.

Both needs are met by one method of the Anthropic Java SDK: `openTelemetry(...)` on `AnthropicOkHttpClient.builder()`. It takes a built `OpenTelemetryOptions` object to configure OpenTelemetry tracing for that client, or `false` to switch tracing off for that client.

```java
var envOptions = OpenTelemetryOptions.fromEnv();
var gradingClient = AnthropicOkHttpClient.builder()
    .fromEnv()
    .openTelemetry(envOptions.toBuilder()
        .tracerProvider(tracerProvider)
        .build())
    .build();

var quietClient = AnthropicOkHttpClient.builder().fromEnv().openTelemetry(false).build();
```

`tracerProvider` is the application's OpenTelemetry tracer provider. Because the choice is made on each client's builder, the two clients live in the same program with different settings: essays go through `gradingClient`, and the warm-up script uses `quietClient`.